Getting Claude Cowork to follow one's own meeting-prep standards on every future run takes a few minutes of conversation. One route turns the current task into a personal skill, and the other folds feedback into an existing plugin skill, in this case the Productivity plugin's `/start`. Either can be requested by telling Claude: "Make what we've done in this task so far into a skill, or edit the /start skill with my feedback."